**MCP server reports a different session ID than hooks**

*Q: Experienced user here. My stdio MCP server logs `CLAUDE_CODE_SESSION_ID`, and after `claude --continue` it doesn't match what my hooks log. Bug?*

A: It's expected behavior. Claude Code sets `CLAUDE_CODE_SESSION_ID` in the stdio MCP server's subprocess, and that process retains whatever ID it was spawned with. What it gets depends on how you resume. With `--continue`, or with `--resume` and no explicit ID, the server may be handed the initial startup ID instead of the resumed one. When you name the session, the server receives the resumed ID, the same one that hooks and Bash tool commands see:

```bash
claude --resume <session-id>
```

Use the explicit form when the MCP server's logs must line up with hook and Bash logs after a resume.